Before sharing his notebook with a study group, a law student deletes the secret string that connects his Python code to Claude, then pastes it back afterward. He has nearly forgotten the first step twice.

That string is his Claude API key. The Claude Cookbook guide "Summarization with Claude" (August 7, 2024) creates the Python client with the key written directly in the code, where the placeholder is replaced by the actual key:

```python
import anthropic

api_key = "ANTHROPIC_API_KEY"  # Replace ANTHROPIC_API_KEY with your actual API key
client = anthropic.Anthropic(api_key=api_key)
```

The guide also gives an alternative that keeps the key private. He can set up a `.env` file that holds the key and load it like this:

```python
from dotenv import load_dotenv
load_dotenv()
```

With the key in that file instead of the notebook, he no longer has to edit it out before sharing.